Ruby teams that type-check with Sorbet can make their Claude API request parameters typesafe, since the Anthropic Ruby SDK includes comprehensive type definitions in Sorbet's RBI format while not depending on `sorbet-runtime`. A message written as a hash is a valid argument to `anthropic.messages.create`, yet it gives up type safety. The typesafe equivalent constructs an `Anthropic::MessageParam`.

```ruby
# Works, not typesafe:
messages = [{role: "user", content: "Hello, Claude"}]

# Typesafe:
messages = [Anthropic::MessageParam.new(role: "user", content: "Hello, Claude")]
```